**Creating a scheduled agent deployment on Claude Platform on AWS gives me a 400. Agent, environment and schedule are all set. What might be missing?**

Check whether the agent has an `execution_identity`. On Claude Platform on AWS, every run of a Claude Managed Agents scheduled deployment (beta) creates its session as an IAM role in your AWS account. The agent names that role, and creating a deployment for an agent that lacks the field returns a 400 error. Set `execution_identity` to this shape, with your own role's ARN:

```json
{"type": "aws_role", "role_arn": "arn:aws:iam::123456789012:role/example-role"}
```

The field can be supplied only at agent creation, so an agent without a role has to be replaced by a new one that has it.